A language-practice site built by Yuki keeps one shared hash of settings and edits it whenever a learner picks a different level. Soon one learner's change shows up in another learner's conversation. The cause is how message threads work in the Anthropic Ruby SDK. A message thread (beta) keeps a conversation on the server, and the objects passed to it are not copied. An edit to such an object can reach later requests, including automatic resumes, which are the requests that continue a turn that stopped early.

The fix is to give each user their own thread and their own objects, built fresh rather than shared:

```ruby
def thread_for(client, level)
  client.beta.messages.thread(
    model: "claude-sonnet-5-6",
    max_tokens: 1024,
    system_: "You tutor French at the #{level} level."
  )
end
```